**I fine-tune YOLO models on cloud GPUs most weeks. I assume the Ultralytics YOLO plugin's training skill covers that and not only local runs?**

Your assumption holds. The yolo-training skill in the Ultralytics YOLO plugin for Claude is for training, fine-tuning or validating Ultralytics YOLO models in three places: Ultralytics Platform, cloud GPUs and local code.

Its description names the Python method `model.train()` and the CLI commands `yolo train` and `yolo val`, the latter being for validation. Remote metric streaming is also listed, along with training settings such as epochs, batch, imgsz and devices.